**The model table shows `global`, `us` and `eu` prefixes for Claude on Amazon Bedrock, but my app runs in just one region. What tells me which of those IDs work there?**

Ask AWS directly with the AWS CLI:

```bash
aws bedrock list-inference-profiles --region us-west-2
```

Swap `us-west-2` for the region your app calls from. The command prints the inference profile IDs you can call from that region. An inference profile ID is a routing prefix, a period and a base model ID, such as `global.anthropic.claude-opus-5-6` for Claude Opus 5.6, and it is the value you pass as the model on the `bedrock-runtime` endpoint. Checking is worthwhile because AWS adds prefixes over a model's life, so a published table can differ from AWS's own model cards.